An engineer at a stamping plant designs in SolidWorks, and the plant tracks production in a system that a former employee wrote in-house. He assumes that the Claude for Manufacturing plugin will turn both away.

It accepts them. The plugin has four supported connectors (Microsoft 365, Oracle NetSuite, Infor M3 and Autodesk Fusion), but any other system, such as SAP, SolidWorks, Limble or a homegrown MES, is accepted by name. From then on it runs on exports, the files that the system already produces.

Step 12 of the `onboarding` skill, the last step, reports how each such system could be connected. The connecting itself is done by a separate skill, `custom-connector`, later and only when the plant chooses to do it.